**Q: We upgraded Claude Code, and our OpenTelemetry dashboards now show more requests, tokens, and cost. Did the new version start sending extra traffic?**

If the upgrade took you to v2.1.349 or later, the rise can come from logging. Starting with that version, Claude Code logs requests that earlier versions were already sending without logging them. Request counts, token totals, and costs on a dashboard can all go up as a result.

The added `api_request` events cover two groups. One is cancelled or failed responses, which are marked with `request_status`. The other is background requests such as model validation, quota checks, and API key checks. Account for these events when you compare numbers from before and after the upgrade.